**Reads outside the working directories**

Reading outside the working directories is handled two ways in Claude Code under the read block. File tools refuse the read outright, a deny that the sec-default mod leaves holding unchanged. A shell command doing the same read produces an ask, and so, while the block is active, does a command the model wants to run outside the sandbox, since the sandbox confines its reads. On both asks the engine names the responsible setting, `permissions.blockReadsOutsideWorkingDirectories`.